Mei-Ling is writing a script that talks directly to `https://registry.modelcontextprotocol.io` to look up Model Context Protocol (MCP) servers. She has been working out the interface by trial and error and wants a complete, machine-readable description of that exact host.

She is calling the Official MCP Registry API, the REST API served at that address. Its OpenAPI spec can be downloaded from the service itself:

```
https://registry.modelcontextprotocol.io/openapi.yaml
```

This spec is the right one for her script because the Official MCP Registry API is a superset of the MCP Registry API, the general interface that third-party MCP registries provide. The official service covers everything in the general interface and goes beyond it. Since the MCP Registry is in preview, breaking changes or data resets may happen before general availability.